**Undoing an agent's bad overwrite**

An agent replaces a good style guide with a worse one, and the developer wants yesterday's text back. Claude Managed Agents memory stores, a beta feature that persists information across sessions, offer no single call that reverts a memory. The fix takes two requests. One fetches the earlier memory version, the `memver_...` record that captured the good text. The other writes that record's `content` onto the still-existing memory with the update call, `POST /v1/memory_stores/{memory_store_id}/memories/{memory_id}`.